The campaign spreadsheet that Claude made for Lucia, a hotel group's marketing coordinator, has the right numbers, but her property managers squint at dense tables and keep asking to see only their own segment.

She can ask Claude for visual polish in a follow-up message about the same spreadsheet. Heat maps bring out patterns, charts show the larger trends, and dropdown menus let each reader filter the data. A request that covers all three:

```
Enhance the spreadsheet by adding data visualizations (heat maps to show
patterns, charts for larger trends) and dropdown menus for easy filtering.
```

Lucia continues the existing conversation with Claude for this, and afterward she should open the downloaded Excel file to check the result, since the chat preview may not show all formatting.